**Don't revoke old tokens when answering a skill refresh**

A bootstrap endpoint that issues a fresh token and invalidates the previous one can leave the Claude Office add-in holding a dead token, because on some calls the add-in ignores tokens and every other setting and takes only the `skills` array. Earlier tokens must stay valid until expiry. An unreachable endpoint or a 5xx, 408, 425, or 429 answer gets as many as three retries, unlike skill file downloads, which get none. This describes the user-triggered skills-refresh call in Claude for M365 on third-party platforms.